Proposing a fix is allowed and carrying it out is not: Claude can open a revert PR or hand over a flag-ramp plan ready to paste, a person executes it, and Claude then watches the metric return to baseline at each ramp step. Access to monitored systems is read-only, no allowlist exists to expand, and output is limited to messages, log entries, pages, proposed PRs and the opt-in weather report page. Teams wanting automatic fixes need a separate system with separate review and a named owner. "No auto-mitigation, period" is the rule in Anthropic's On-Call Kit.